**`Pathname("report.pdf")` as an upload argument**

The expression `Pathname("report.pdf")` marks a value as a location on disk when Ruby code uploads to the Claude Files API. It matters because `client.files.upload` in the Anthropic Ruby SDK never opens a plain `String` as a path and sends the string itself as the file's contents. Wrapping the location, then passing it to `Anthropic::FilePart.new` with a MIME type, sends the actual PDF. The call needs SDK 1.64.0 or later and no beta header.

```ruby
require "pathname"

file = client.files.upload(
  file: Anthropic::FilePart.new(Pathname("report.pdf"), content_type: "application/pdf")
)
```